**Auditing the lifecycle of several Claude models at once**

An engineer who maintains services on Claude Sonnet 5.6, Claude Haiku 5.5 and, with Anthropic's verification, Claude Mythos 5.1 may want each model's lifecycle status and retirement commitment. For Claude Mythos 5.1, the retirement date is not sooner than September 1, 2027, although Claude Mythos 5.2 is already the current Mythos model. One Claude Platform page lists status and retirement commitments for every Claude model: https://platform.claude.com/docs/en/about-claude/model-deprecations, titled "Model deprecations".